# The MCP Agents Interest Group: purpose and origin

The Model Context Protocol (MCP) community includes a group devoted to agent-backed systems, meaning systems in which an agent does the work behind the interface. It is called the Agents Interest Group, or Agents IG, and its group type is Interest Group. Its mission is to make interactions with agent-backed systems interoperable over MCP.

The group's charter begins with a description of current practice. An agent-backed system today usually reaches its callers in one of two ways: it is exposed as an ordinary tool, or it is wired in through an integration specific to one framework. That practice leaves four concerns to ad hoc conventions:

- durable execution
- capability discovery
- delegation
- multi-turn interaction

The Agents IG does not assume that every one of these gaps needs a change to MCP. Its job is to evaluate which remaining gaps require protocol support. Working from production use cases and prototypes, it will recommend how to evolve the protocol, create additional extensions, or document how the primitives that MCP already has should be used consistently.

To ground that work, the group studies agent-backed MCP use cases. The patterns it names include agent-as-tool, remote-agent, and supervisor/sub-agent arrangements. The question asked of them is whether an Agents Extension, a possible addition to MCP for agents, is needed to complement Tasks, which another MCP group owns.

The group did not start out as an Interest Group. Its initial charter was dated 2026-08-04 and established it as the Agents WG (Working Group). On 2026-10-16 it was converted to an Interest Group, and its scope over Tasks moved to the Tasks and Events WG.